**I assumed the Gainsight community plugin for Claude was for members looking for help in a forum. Is that who it's aimed at?**

No, the intended user is the person running the community. The Claude marketplace listing for Gainsight (Customer Communities), which is the Gainsight Community MCP, calls it "purpose-built for community managers who'd rather ask their AI than navigate multiple dashboards." The tasks the listing names fit that role: reviewing moderation queues, browsing leaderboards, auditing the community's structure, finding content gaps and pulling engagement trends. The idea, as the listing presents it, is that a manager puts a question to Claude instead of opening several dashboards to find the answer.